**About five business days for a Claude API bank transfer**

Around five business days is how long processing can take when an organization pays a Claude API invoice by bank transfer. An invoice may not show as settled right away for that reason. Provided the complete amount has arrived, with no shortfall of even a few cents, the invoice is marked paid automatically.